The beta value `server_timeout` shows up in `stop_reason` after the Claude Messages API ends a request at or before its server timeout. It concerns requests with Resumable Messages enabled, a beta feature in which one turn can span several requests. Output from such a response is truncated. Next, inspect `stop_details.resumption`: if its type is `available`, resume the turn.